**Q: Chat UI on the Claude Messages API with async tools. Someone asks "how much longer?" mid-wait. In what order do the blocks go?**

Stop holding the `wait` call (leaving it unanswered) and send one `user` message. Answer the call with an ordinary `tool_result`, include any late results from your running tools, and put the user's own text last. If a call stays running, Anthropic recommends adding a space and then this text to the end of the wait answer's `content`:

```text
If a message from the user follows that you have not answered and it needs a tool call, make that call now. Otherwise write your reply in a response with no call, even if you can only say that the work is still running. Do not call wait in that response.
```